# Decision Guide: Choosing a Zoom Sample by Front-End Framework

Zoom's official repositories at github.com/zoom include samples for several front-end frameworks. The Zoom plugin in Anthropic's knowledge-work-plugins repository lists them under separate Meeting SDK and Video SDK headings. Most of the Video SDK's framework samples use the UI Toolkit, the prebuilt video chat UI found in `videosdk-zoom-ui-toolkit-web`.

**If the app is written in React,** the Meeting SDK integration sample is `meetingsdk-react-sample`, and the UI Toolkit version is `videosdk-zoom-ui-toolkit-react-sample`.

**If the app is written in Angular,** choose `meetingsdk-angular-sample` for the Meeting SDK or `videosdk-zoom-ui-toolkit-angular-sample` for the UI Toolkit.

**If the app is written in Vue.js,** three repositories apply. The Meeting SDK has `meetingsdk-vuejs-sample`, the UI Toolkit has `videosdk-zoom-ui-toolkit-vuejs-sample`, and the Video SDK adds a Vue/Nuxt quickstart called `videosdk-vue-nuxt-quickstart`.

**If the app uses no framework,** the vanilla JavaScript samples are `meetingsdk-javascript-sample` for the Meeting SDK and `videosdk-zoom-ui-toolkit-javascript-sample` for the UI Toolkit.

**If the app is built on Next.js,** the listed match is on the Video SDK side, where `videosdk-nextjs-quickstart` covers Next.js integration.

**If the app runs on Electron,** the Video SDK group offers `videosdk-electron-sample`.

**If no framework has been chosen yet,** the Video SDK group also contains `videosdk-workshop`, which is a workshop project.